**A `400` for a denied model at `/v1/messages` on the Claude apps gateway**

Client behavior can't get around a model restriction on a Claude apps gateway, because the server itself answers `400` at `/v1/messages` for any model the user's policy denies. That includes the starting model of a new session, which is checked even though the developer hasn't picked anything yet, so it has to be one the policy permits. The list behind the check is the policy's `availableModels` in the `managed` block of `gateway.yaml`. Leaving that list empty blocks all models.